**Keeping control after a user leaves the console's settings**

A Claude Desktop user can walk away from the settings that come from the Enterprise Admin Console, so an administrator needs limits that survive that step. One such limit sits on the device: a machine-level managed profile that carries `forceLoginOrgUUID`. A second sits on the network, enforced by the firewall or secure web gateway. The third belongs to the inference provider, whose own access policies govern who may send it model requests. All three continue to apply when the console's settings are no longer in use.